Instructions to think less, such as "answer directly without deliberating," were usually obeyed by Claude Fable 5.1. On Claude Fable 5.2, the same addition does not stop the model from thinking when effort is `medium` or higher. Anthropic recommends deleting such lines during migration and lowering the effort level, the setting that determines how much Claude Fable 5.2 thinks and how many tokens it uses.